A law librarian has been asked to support the school's immigration clinic this semester. She needs to know which legal databases the clinic's AI tool can reach, so that she can tell students where a given citation came from.

Claude for Law School Clinics, a plugin in Anthropic's claude-for-legal repository on GitHub, names two legal research connectors. CourtListener supplies Free Law Project's U.S. court opinions and PACER dockets. Descrybe offers primary-law search, citation lookup and quoted-language verification.

The plugin's README describes these connectors as more than data sources: they separate a verified citation from one that still has to be checked. When a citation is retrieved through CourtListener or Descrybe, the plugin tags it with its source, so the librarian or a student can trace it back.